**Design note: side effects of polling Security posture**

Our job calls the Claude Compliance API endpoint `GET /v1/compliance/organizations/{organization_id}/security_posture` once a day for each linked organization on Claude Enterprise. This note lists what a call does and does not leave behind.

**Fresh evaluation.** Each request makes the endpoint evaluate all of the controls again. The `evaluated_at` value in the response gives the time at which that happened, and we store it beside each response body.

**No retained result.** The endpoint does not save what it computed. History is therefore our responsibility: a response we discard is not kept for us by the call that produced it.

**No effect on attestations.** Each control entry has an `attestation` field with the control's Security posture attestation or `null`. A call ends no attestation, so retrying a request cannot terminate one.

**One activity per request.** The trace a call does leave is a single `compliance_api_accessed` activity. This applies whether we authenticate with a key for the parent organization or with a key for one organization on Claude Enterprise.

**Retries add activities.** Recording depends on the request passing the key, scope, and version checks with no query parameter attached, and success is not required. If an otherwise valid call returns a 503 and the job retries successfully, we expect two activities for that organization, one for each request. Any dashboard that counts activities should label the figure as requests rather than successful reads.